The Gainsight Community MCP, listed in the Claude marketplace as Gainsight (Customer Communities), connects a Customer Community to Claude and names a specific audience. Its listing describes it as "Purpose-built for community managers who'd rather ask their AI than navigate multiple dashboards." By that description, the intended user is a community manager, and the alternative being replaced is moving between several dashboards.